Next quarter, the team behind a furniture-assembly help bot plans to move its eval results out of a local folder and into a shared storage bucket. One developer fears that the move will break the HTML report the team reads after every tuning round.

The hillclimb eval report tooling on Claude Platform limits the change to one piece. An adapter reads the run data, and a renderer produces `report.html`. They share a single contract, `adapter.load(path) -> dict`, where the returned dict matches the hillclimb state schema (v2). The renderer has no opinion about where the data came from.

After the move, the developer needs only an adapter that reads the bucket and returns the same kind of dict. Three top-level fields are required: `metrics`, `variants` (baseline first) and `examples`. The renderer shows the optional fields that are present and hides the ones that are absent.